A birdwatching app's maintainer has been running one agent for internal refactoring and now has a second job in mind: checking the app's species names against published online checklists. She wonders whether to simply give both agents the internet.

In Claude Managed Agents, web access is decided tool by tool, with the `enabled` setting on `web_fetch` and `web_search`. The checklist job, as described, needs the web, so its agent can turn them on. The refactoring agent keeps both off, and so would any general-purpose or open-ended agent; in that case, tell the user how to switch them on. With the Go SDK, the checklist agent's toolset `Configs` look like this:

```go
Configs: []anthropic.BetaManagedAgentsAgentToolConfigParamsUnion{
    {OfWebFetch: &anthropic.BetaManagedAgentsWebFetchToolConfigParams{Enabled: anthropic.Bool(true)}},
    {OfWebSearch: &anthropic.BetaManagedAgentsWebSearchToolConfigParams{Enabled: anthropic.Bool(true)}},
},
```

The refactoring agent passes `anthropic.Bool(false)` for both.